An approved customer gets no status label in the Claude Console during Enterprise Frontier Safeguards (EFS) onboarding. The Console displays **Pending** for an undecided user profile and **Rejected** for a declined one, and it shows nothing once Anthropic approves. A platform that wants to see the approval itself has to go to the Claude API: it sends `GET /v1/user_profiles/{id}` for the customer's profile and reads `programs.efs` in the response (`Programs.Efs` in C# and Go).